A data migration agent runs for hundreds of steps, and its team is tired of maintaining code that summarizes old turns. They would like the API to write the recap once the conversation gets large.

The agent uses message threads (beta, header `message-threads-2026-08-12`), which keep the conversation on the server so each request sends only new messages. The fitting feature is compaction at a token threshold: the API writes the summary when the conversation reaches a token threshold. A thread accepts one form of the `compact_20260112` edit for this, on the Claude API, Claude Platform on AWS, and Claude in Microsoft Foundry.

Because a thread is append-only, compacting means starting a new thread from the summary. Compaction on demand is not available with threads. The other option is a summary written in the team's code and sent in a new create request, which works wherever threads do.